**What HD video and virtual backgrounds depend on in web Zoom meetings**

Four advanced capabilities of a meeting embedded with the Zoom Meeting SDK for Web share one enabler. They are background noise suppression, virtual backgrounds, gallery view, and video at 720p or 1080p. The zoom-meeting-sdk-web skill in the Zoom plugin for Claude attributes all four to SharedArrayBuffer, a browser feature it marks as critical for HD.